**To clean up history after our in-house recap, I filter out blocks of type `thinking`. Is that the whole job?**

There's a second type to remove: `redacted_thinking`. When kept turns would fail the Claude API's prefix check, where a model with preserved thinking such as Claude Fable 5.1 verifies thinking against the conversation that produced it, delete both block types and leave every other block in those turns as it is. In Python, where `content` is a kept assistant turn's list of blocks:

```python
cleaned = [
    block for block in content
    if block.type not in ("thinking", "redacted_thinking")
]
```

The same fix covers turns after a cut or turns kept by pausing after threshold compaction. Claude then reads those turns without that reasoning, and output token usage can rise. Preserving the thinking requires an API-written summary through compaction (beta).